A marketing intern has just been given access to a video assistant and is staring at an empty chat box, unsure how to phrase a useful request about a competitor's product webinar. The Claude marketplace listing for the VideoDB connector offers three sample prompts to try. For studying how the video is made: "Break down this video shot by shot: framing, on-screen text, and pacing." For pulling out one topic: "Find where they discuss pricing in this video and combine those moments into one clip." For text and captions: "Transcribe this video and add in captions." The pricing prompt fits the intern's webinar directly; he would share the public link and send it as written.